**`AssignNewUserToRunningBO` and `SwitchAssignedUserToRunningBO`**

`AssignNewUserToRunningBO` and `SwitchAssignedUserToRunningBO` are methods of `IBOAdmin`, the Admin-role interface in the Zoom Windows Meeting SDK, and they apply to breakout rooms that are already running. The first places a new user in a room. The second moves a user who already has an assignment into a different room. They are distinct from `AssignUserToBO`, the Creator-role call used before rooms start. The Zoom plugin in Anthropic's knowledge-work-plugins repository shows both.

```cpp
bool success = admin->AssignNewUserToRunningBO(userId, roomId);
success = admin->SwitchAssignedUserToRunningBO(userId, newRoomId);
```